**Claude Mythos 5.1 safety evals: is that a separate report from Claude Fable 5.1's?**

No, the two models share a single document. Anthropic's system card at https://www.anthropic.com/claude-fable-5-1-mythos-5-1-system-card covers the safety evaluations and the deployment decisions for Claude Fable 5.1 and Claude Mythos 5.1 together, and both names appear in its URL.

The models are closely related. Claude Mythos 5.1 offers the same capabilities as Claude Fable 5.1 and shares its specifications and pricing, but it is available only to organizations verified through Anthropic's verification programs, such as the Cyber Verification Program. Whichever of the two you're researching, that one system card is the place to read about its safety evaluations.